**Why an old yes cannot quote a changed line**

"A stale yes never quotes a line that has since flipped," says the intake form contract in Anthropic's claude-for-manufacturing plugin. When later answers cause re-scoring to alter the recommendation, whether for one line or the whole inquiry, the estimator's confirmation stops covering it. The form sets `bid_decision_state` back to `draft`, does the same for the affected line's `line_bid_decision`, describes the change in `bid_decision_reset`, and repeats Chain 1's Gate 2 with the change named. Declines are exempt from this reset, since reopening a decline takes a new decision. What the estimator originally ruled on is kept in `bid_decision_basis`.